A Zoom RTMS client needs the address of the media server before it can open its second WebSocket, and that address arrives on the first one, the signaling socket. The Zoom plugin's RTMS lifecycle guide (partner-built, in anthropics/knowledge-work-plugins) reads it from the signaling handshake response, the message whose `msg_type` is 2. The client checks `status_code === 0` first, because every other value means the handshake failed. On success it extracts the URL and connects:

```javascript
const mediaUrl = msg.media_server.server_urls.all;
connectToMediaServer(mediaUrl);
```